League organizers using an amateur soccer app first ask Claude to build a standings workbook, then follow up with "which team conceded the fewest goals?" The developer wants the second question answered in the same working environment where the workbook was made.

Container reuse covers this. Agent Skills execute in a code execution container, and a Claude Messages API response reports that container's `id`. Placing the ID in the next request's `container` object, alongside the Skills, continues in the same container. The code execution tool goes in `tools` again. With the Python SDK, where `response1` is the first reply and `messages` holds the conversation so far:

```python
response2 = client.messages.create(
    model="claude-opus-5-6",
    max_tokens=4096,
    container={
        "id": response1.container.id,
        "skills": [{"type": "anthropic", "skill_id": "xlsx", "version": "latest"}],
    },
    messages=messages,
    tools=[{"type": "code_execution_20250825", "name": "code_execution"}],
)
```

The response's `container` object also carries an `expires_at` timestamp.